In Section 9.4.6, the FDA clinical protocol template of the clinical-trial-protocol skill (Anthropic's anthropics/healthcare repository) asks which safety findings would prompt temporary suspension of enrollment and/or study intervention use until a routine or ad hoc safety review is convened. The protocol should say whether halting rules pertain to the entire study, specific study arms, participant subgroups or other components. Example triggers for a review are the overall number of serious adverse events (SAEs), the number of occurrences of a particular type of SAE, severe adverse events or reactions, or increased frequency of events.